A ski resort's developer sketches a small end-of-season script: enumerate every recurring Claude job that staff set up for snow reports, read each job's definition, remove the stale ones, and print who changed what over the winter.

None of those four steps maps to the Compliance API. No endpoint lists scheduled tasks, none retrieves a single task, and none deletes one. The change history is unavailable as well, because the Activity Feed does not record a user creating, editing, or deleting a scheduled task.

What the API does offer, for Claude Enterprise organizations, is the output. The read-only remote session list returns cloud runs of Cowork scheduled tasks, and their transcripts can be retrieved with a Compliance Access Key scoped `read:compliance_user_data`. She rewrites the script as an export and runs it before asking staff to delete their tasks, since a user's deletion also removes those sessions with no recovery through the Compliance API.